A librarian digitizing catalog notes wants a computer to tell that "feline care" and "looking after cats" are about the same thing, even though they share no words. She asks a developer friend how software could measure closeness of meaning.

The friend points her to the embeddings guide in Anthropic's Claude Cookbooks repository, at `third_party/VoyageAI/how_to_create_embeddings.md`. It defines text embeddings as "numerical representations of text strings, represented as a vector of floating point numbers." Once two notes have each been turned into such a vector, the distance between the vectors measures how related the two pieces of text are. Cosine similarity is the popular measure of that distance. Smaller distances predict higher relatedness, so the librarian would embed both notes and compare their vectors: the closer together they are, the more related the texts are predicted to be.